A decision that was talked through in chat and then confirmed by email can turn up twice when both tools are searched. Claude is told to recognize such overlap across tools, group the related results instead of displaying duplicates, and favor whichever version is most authoritative or complete. That is how deduplication works in the `search` skill of the enterprise-search plugin, in Anthropic's anthropics/knowledge-work-plugins repository.